**Q: One variant's column is completely empty in the lite eval report from the claude-api skill. The run finished, so where did the scores go?**

A blank per-variant column in a report built by `build-report-lite.mjs` has two possible causes. The first is the shape of `grade`: it must be a `{metric_id: number}` dict that maps each metric id to a number. The second is that every rep (repeated run of a case) had a non-ok `status`. Check both in your runner's output, fix the cause, and rebuild.

While the report is open, do the other lite check too: confirm that the header's variant count and case count match what you ran. Those counts, plus numbers in every per-variant column, are what you verify in the lite report.